For developers who want to see, manage and interact with every one of their Claude Code sessions from a single place in the command line, Anthropic added a dedicated feature on May 11, 2026. Its name is agent view, and it collects a user's sessions together inside the Claude Code CLI.